To get a first answer out of the Claude API from TypeScript, put the question in a user message, choose a model such as `claude-opus-5-6`, and give `max_tokens` a value such as 16000. Those pieces travel together as `messages`, `model` and `max_tokens` in the object handed to the SDK method `client.messages.create`, whose result is awaited.

```typescript
import Anthropic from "@anthropic-ai/sdk";

const client = new Anthropic();
const response = await client.messages.create({
  model: "claude-opus-5-6",
  max_tokens: 16000,
  messages: [{ role: "user", content: "Which planet is closest to the Sun?" }],
});
```